Lukas maintains the onboarding guide for new engineers, and a recent hire says the fast way of getting Claude Code going on the web no longer matches the guide's steps. Before rewriting anything, Lukas asks whether the organization flipped a setting. The answer is in the Claude Compliance API. A request to `GET /v1/compliance/activities` returns the activity feed, where a `ClaudeOrganizationSettingsUpdated` activity lists changed settings in its `updates` array. An entry whose `type` is `claude_code_quick_web_setup_enabled` means the organization's Claude Code quick web setup setting was changed.

```json
{"type": "claude_code_quick_web_setup_enabled", "previous_value": true, "current_value": false}
```

The values are booleans or null: `previous_value` for the moment before the change, `current_value` for the moment after. Lukas should page until `has_more` is `false` before concluding that no such entry exists.